**One header for by-reference and by-value tool changes**

Suppose a Claude Messages API conversation withdraws one declared tool by name, re-offers another by name, and also defines a new tool in a system message. All three changes run under a single beta header, `inline-tools-2026-09-15`, and `mid-conversation-tool-changes-2026-07-01` can be left off. Where a platform accepts both headers, the inline one is the one to send. Amazon Bedrock and Claude Models on Google Cloud (Google managed) are listed only for `mid-conversation-tool-changes-2026-07-01`. Either way, tool changes require a model that supports mid-conversation system messages, such as `claude-opus-5-6`.